A reviewer at a pharma company opens a competitor table and distrusts any cell claiming that data does not exist, since that often means nobody looked hard. The asset-comps skill in Anthropic's anthropics/life-sciences repository guards against this in its Research phase. Placeholder text such as TBD or Unknown is forbidden for the efficacy and safety of Level 1–2 competitors, the marketed and late-stage drugs.

Claude may write "Not publicly available" only after two steps: checking the canonical source, and running at least one search aimed at disproving the claim. The anti-fabrication protocol and Absence_Claims in `00-research-standards.md` require both. For trial results, that means also searching PubMed, conference abstracts and sponsor press releases. Only then does the item count as researched rather than as a gap.